An upgrade is coming for a plumbing-parts lookup bot that has run for ages on a model older than Claude 4.6. The company opted for US-only routing long ago. Its developer has two questions: did the automatic settings conversion change today's bill, and will moving to Claude Sonnet 5.5 change it?

The first answer is no. Claude Platform migrated legacy global routing opt-outs to workspace geo controls (`allowed_inference_geos: ["us"]`, `default_inference_geo: "us"`), and legacy models see no pricing impact; standard pricing applies to them.

The upgrade is different. Claude 4.6 and later models follow current data residency pricing, where US-only inference costs 1.1x the standard rate on input tokens, output tokens, cache writes and cache reads. The Sonnet 5.5 forecast should include that multiplier for US-only traffic. Global routing is billed at the standard rate, but the workspace must allow `"global"` first.